`sparsePaths` is a field on Claude Code's `github` and `git` marketplace sources, the types that fetch a plugin marketplace from a repository. It is an array of directories for a sparse checkout. The `--sparse` option of `claude plugin marketplace add` sets it. These two source types also accept a `skipLfs` field, but that one has no effect.

```json
{ "source": "github", "repo": "acme-corp/plugins", "sparsePaths": [".claude-plugin", "plugins"] }
```